**`-r` / `--raw-output` in the `ant` CLI**

The `-r` flag (long form `--raw-output`) of Anthropic's `ant` CLI for the Claude API prints a string result without quotes, following jq semantics. It is meant to be paired with `--transform`, which picks a field from the response using a GJSON path. Together they produce a bare scalar that a shell variable can hold:

```sh
AGENT_ID=$(ant beta:agents create --name "My Agent" --model '{id: claude-sonnet-5-6}' \
  --transform id -r)
```

Here `ant` creates a Managed Agent (beta), `--transform id` selects the `id` field, and `-r` strips the quotes before the value lands in `AGENT_ID`.